**Q: One of our AI policy commitments came out yellow in the aia-generation assessment. Can we note the mismatch and launch anyway?**

No. Section 7, AI policy consistency, of the default template in the aia-generation skill (ai-governance-legal plugin, anthropics/claude-for-legal) compares the system with each commitment in the company's AI policy, as recorded in the plugin's CLAUDE.md file. Every commitment is rated 🟢, 🟡, 🟠 or 🔴 in a table with a notes column.

Yellow is already enough to require action. If any item is 🟡 or worse, either the policy must be updated before deployment or the design must change. The template puts it this way: "One of them has to change — not both flagged and left open."